In the `k12-lesson-differentiation` skill from anthropics/k12-teacher-skills, `differentiation.json` is the lesson's content file, and nothing students read or use belongs on a page unless it is in that file, decoration aside. If Claude added something while designing, it puts the addition into `differentiation.json` and the plan first. Everything a worksheet uses should be named in the plan. A number line the plan talks about has to be there to see, in the Claude Doc or on the Teacher figures page of the Design canvas.